**I'm writing my first MCP client. How does it tell the server that it can handle a task instead of an immediate tool result?**

In the example flow of SEP-2663, the MCP Tasks Extension proposal created 2026-04-27, the declaration travels with the `tools/call` request itself. The client lists the extension `io.modelcontextprotocol/tasks` in its client capabilities inside `params._meta`:

```json
{
  "jsonrpc": "2.0",
  "id": 2,
  "method": "tools/call",
  "params": {
    "name": "hello_world",
    "arguments": {},
    "_meta": {
      "io.modelcontextprotocol/clientCapabilities": {
        "extensions": {
          "io.modelcontextprotocol/tasks": {}
        }
      }
    }
  }
}
```

A task is a handle that the client polls for the eventual result. The extension's value in this example is an empty object. Declaring it signals support, and the server then decides for each request whether to create a task.